Capping every Claude API request at 20 seconds is one line when you build the client in the Anthropic Ruby SDK:

```ruby
anthropic = Anthropic::Client.new(timeout: 20)
```

A five-second cap for just one call looks like `request_options: {timeout: 5}` among that call's arguments. Watch the effect on streaming: either setting also cuts off any stream that lasts longer than the chosen number of seconds. Both forms configure the same option, `timeout`.